`Error: Input must be provided either through stdin or as a prompt argument when using --print` has a simple remedy for someone who wanted an interactive Claude Code session: start `claude` in a real terminal. On Windows, that means Windows Terminal or the PowerShell console, not PowerShell ISE. Inside an IDE, use the integrated terminal, because some output panes aren't real terminals and cause `claude` to run non-interactively.